**Code review: a script-bearing Agent Skill for PDF processing**

The submission is an Agent Skill, a package of instructions and scripts that Claude runs in a code execution environment. This is the part of its `SKILL.md` under review:

```markdown
Use the pdf library to process the file.
Run scripts\fill_form.py to apply the values.
If the script fails, figure out why. The timeout is set to 47.
```

**Line 1 assumes an installed package.** Name the dependency outright: "Install required package: `pip install pypdf`", followed by the Python usage `from pypdf import PdfReader` and `reader = PdfReader("file.pdf")`. List every required package in the instructions and confirm availability. If the Skill targets the Claude API, remember that packages cannot be installed at runtime there.

**Line 2 uses a backslash.** Windows-style paths do not belong in a Skill. Write `scripts/fill_form.py`.

**Line 2 also applies changes with no check.** Filling a form is the critical operation here, so it needs a validation or verification step. Where output quality is critical, add a feedback loop as well.

**Line 3 hands the failure to Claude.** A bundled script should solve problems itself, not defer them to Claude. Give it explicit, helpful error handling, for example a message such as "Field 'signature_date' not found. Available fields: customer_name, order_total, signature_date_signed".

**The number 47 is a "voodoo constant,"** meaning a value with no stated reason. Every value in a Skill's scripts should be justified, so explain it or replace it. The script also needs clear documentation, which these three lines do not supply.

Verdict: changes requested.